Writing a `catch` clause around a Claude API call in Java raises a practical matter: where does the exception class come from? It is not kept with the message types in `com.anthropic.models.messages`. The Java SDK gives errors a package of their own, `com.anthropic.errors`, which supplies classes such as `RateLimitException`, `NotFoundException` and `AnthropicServiceException`. A handler that deals only with rate limits needs this import:

```java
import com.anthropic.errors.RateLimitException;
```